To initialize an MCP tunnel or renew its server certificate from a Docker Compose deployment on Claude Platform, start a one-off run and name the subcommand at the end:

```bash
docker compose run --rm setup <subcommand>
```

Putting `renew-cert` in that position issues a new server certificate, and `init` provisions the tunnel. The program being executed is the `setup` binary, which ships inside the `mcp-proxy` image. MCP tunnels are in research preview on Claude Platform.